Customers of a moving company tend to tell whole stories: the date, the weather, the crew, and somewhere in the fifth sentence, a request for money back on a damaged lamp. The developer's prompt says only "categorize this" above the message.

Anthropic's example ticket routing prompt for the Claude API begins by giving Claude a clearly defined role as a classification system:

```
You will be acting as a customer support ticket classification system.
```

After the ticket text, it directs Claude to analyze carefully and find what the customer is really after:

```
Please carefully analyze the above request to determine the customer's core intent and needs. Consider what the customer is asking for or has concerns about.
```

The moving company can reuse both passages, then add its valid intent categories, a few examples, and format instructions.